Sam's Model Context Protocol (MCP) client for a deployment tool never shows the second confirmation prompt. The cause turns out to be his duplicate filter: the server labeled a question asked before the background job started and a question asked during the job with the same key, and the filter discarded the later one.

Under the MCP Tasks Extension (SEP-2663, created 2026-04-27), that key reuse is allowed. Multi round-trip requests (MRTR) gather input synchronously, and a task runs asynchronously afterwards. Both flows have a field named `inputRequests`, but they keep separate state. Key uniqueness for a task's `inputRequests` is scoped to the lifetime of that task and does not extend to keys from the preceding MRTR phase.

Clients do not need to deduplicate across the two flows, so Sam stops comparing task keys with MRTR keys. The SEP is Final and historical; the current specification is authoritative.